Before a macOS app initializes the Zoom Video SDK, it asks its backend for a token. Getting that token is the opening move, ahead of SDK initialization, joining a session or starting any media. The guidance appears as step 1 of the operational sequence in the macOS Lifecycle Workflow page, part of the video-sdk skill in the partner-built Zoom plugin for Claude in Anthropic's knowledge-work-plugins repository.